A finance analyst drafting next quarter's cloud budget learns that the company will hold its own Claude inputs and outputs, and asks where they go and who sends the bill. With Anthropic's Enterprise Frontier Safeguards (EFS), the customer brings its own storage, since neither Anthropic nor the cloud provider keeps a copy of the data. That storage is Amazon S3 or Google Cloud Storage in the customer's own account, depending on where the customer uses Claude. The cloud provider bills for it as usual. The bill includes reads, writes and key operations, plus any applicable network transfer, so the analyst should look for these items on the cloud provider's invoice.